**Q: Claude Tag, AWS SigV4 connector, HTTP 502 with "injection failed". Meaning?**

A 502 whose reason starts like this means Agent Proxy, the component that signs outbound AWS requests with your stored credential, couldn't sign the request:

```
injection failed ("<connection name>")
```

Read the rest of the reason text, because it names the cause. The Claude Tag troubleshooting entry titled "An AWS request fails after a successful sign-in" lists each cause that the reason text can name, along with its fix. Don't skip it because the title mentions sign-in: the causes and fixes are identical for a connector that stores an access key.